`"type": "compaction"` identifies the content block that the Claude Messages API returns when threshold compaction (beta header `compact-2026-01-12`) is triggered by input tokens reaching the configured threshold. The block comes at the start of the assistant response, and its `content` holds the summary. Unless the request pauses after compaction, ordinary blocks such as `text` come next:

```json
{
  "content": [
    {
      "type": "compaction",
      "content": "Summary of the conversation: The user requested help building a web scraper..."
    },
    {
      "type": "text",
      "text": "Based on our conversation so far..."
    }
  ]
}
```